`claude_plugin_security_scan_completed` is an activity type in Anthropic's Compliance API, returned by `GET /v1/compliance/activities`. It records that a security scan of a plugin completed and produced a verdict. `scan_id` identifies the scan, and `verdict` is one of `pass`, `warn`, `fail`, `unknown` or `unspecified`. The scanned plugin is described by `plugin_id`, `plugin_name` and `plugin_version`, each of which is optional and can be null.